**Async tools in Claude Managed Agents: what they are and how to enable them**

An agent that calls a slow tool can go quiet for minutes, and users can't ask it anything until the tool returns. Async tools, part of Claude Managed Agents (beta, header `managed-agents-2026-04-01`), address that problem. With the feature on, the agent continues its work and responds to messages while tool calls are still running. It issues those calls from short scripts that it writes itself.

Four things must be in place before a session can use the feature:

- A configured agent whose model supports async tools.
- A supported model on every predefined agent that the agent lists for subagents or workflows.
- An agent environment.
- The latest version of the SDK or the CLI.

The feature is switched on in the request that creates the session. The parameter is `async_tools` with the value `{"type": "enabled"}`. Java and PHP spell the name `asyncTools`, and C# and Go spell it `AsyncTools`. In Python, given an existing `agent` and `environment`:

```python
session = client.beta.sessions.create(
    agent=agent.id,
    environment_id=environment.id,
    async_tools={"type": "enabled"},
)
print(session.id, session.async_tools.type)  # sesn_01... enabled
```

The returned session reports the setting in `session.async_tools.type`, which reads `enabled` here.

Creation is the only moment to make this choice, because the setting is fixed for an existing session. Its reach is wide: it applies to the session's primary thread, to subagents, and to the threads of workflow runs.